**Turning a widget action into a conversation turn**

When someone picks an order inside an MCP app widget and Claude should reply to that choice, the action has to show up in the chat as a visible message. Because the widget is speaking for the user, the message carries `role: "user"`, and its content is an array in the form `[{ type: "text", text: "..." }]`. The messaging reference in Anthropic's `build-mcp-app` skill (`mcp-server-dev` plugin) names the method for this on the `@modelcontextprotocol/ext-apps` `App` instance: `app.sendMessage`.

```js
app.sendMessage({ role: "user", content: [{ type: "text", text: "User selected order #1234" }] });
```